**Is `anthropic-version` mandatory on List Workspace Members?**

*I was under the impression that my request to list a Workspace's members in the Claude API must carry a version header. True?*

For the List Workspace Members endpoint, `GET /v1/organizations/workspaces/{workspace_id}/members`, the `anthropic-version` header is defined as optional. Its value is a string, and it travels as an HTTP header, separate from the path and query parameters. If you choose to send it, a curl request looks like this:

```bash
curl https://api.anthropic.com/v1/organizations/workspaces/$WORKSPACE_ID/members \
    -H 'anthropic-version: 2026-10-21' \
    -H "Authorization: Bearer $ANTHROPIC_API_KEY"
```

In that request the version string is `2026-10-21`, and the second header carries the API key.